Accurate pricing for an Uber trip estimate comes from being precise about both ends of the ride: where the rider is picked up and where the rider is dropped off. That advice appears in the Claude marketplace listing for the Uber plugin for Claude, which says that a precise pickup and dropoff location ensures accurate pricing.